While testing a research assistant on Claude Fable 5.1, a developer asks the Claude API to summarize older messages, receives the summary, and marks her test as passed. She takes the success as proof that reasoning in the recent turns she left out is still usable.

The response proves no such thing. Compaction (beta, header `compact-2026-09-04`) returns a block that replaces the summarized messages, but that response is silent on whether thinking in the kept turns holds. Claude Fable 5.1 has preserved thinking, whose prefix check compares returned thinking with its original conversation, and the answer appears on the first request after the swap.

Her assertion belongs on that follow-up request. She sends the block, the kept turns and a new `user` message, with `thinking.block_binding.prefix_mismatch_behavior` set to `"error"` and the additional `thinking-binding-controls-2026-08-01` beta header. A 200 with an empty `input_transformations` array shows that the thinking held.